**Q: In Anthropic's support-ticket compaction example, what set off the context reset? Did the code do it manually after each ticket?**

It was automatic and driven by token volume, not by a ticket being closed. The example, a Claude Cookbook tutorial from November 24, 2025, uses SDK-based compaction: the `compaction_control` parameter of the Anthropic Python SDK (0.74.1 or later) watches token usage and summarizes the history when a configurable threshold is exceeded.

In that workflow, the context reset once processing several tickets had generated 5k+ tokens of tool results. Both resets landed mid-ticket: the first summary listed TICKET-3 as in progress, and the second listed TICKET-5 as in progress. If you run Opus 4.6, use the recommended server-side compaction, which manages context without SDK-level configuration.